An aquarium-stocking advisor uses a Claude model from before Opus 4.6 and Sonnet 4.6. Its developer wants the model to work through tank size and fish compatibility before answering, and his first draft allows 800 tokens of reasoning so that replies stay quick.

Claude models older than the adaptive-thinking ones (Opus 4.6+, Sonnet 4.6+, Fable / Mythos 5/5.1/5.2) request extended thinking with `"type": "enabled"` and a `budget_tokens` number. Two limits apply to that number: the minimum is 1024, and it must be strictly less than the request's `max_tokens`. A budget of 800 is too low, and a budget equal to `max_tokens` is too high.

The smallest allowed budget looks like this in the Messages API body:

```json
"max_tokens": 16000,
"thinking": {"type": "enabled", "budget_tokens": 1024}
```